**Checking the books without switching windows**

Priya owns a small furniture workshop and keeps her accounts in DualEntry. She often has a conversation with Claude open while she plans the month, and she wants to know whether she can look at her accounting data from there instead of moving between windows.

The DualEntry plugin, listed on the Claude marketplace at claude.com/marketplace/plugins/dualentry, is meant for this. It lets users search, create and manage their DualEntry accounting data from a Claude conversation. The listing describes it as a way to "run your books without leaving the conversation." To start, Priya opens the DualEntry page on the Claude marketplace and uses its "Add to Claude" link, which opens in a new tab.